**Recurring checks and on-demand sessions**

A daily morning pass through email, a weekly pull of metrics, and a fresh Claude Cowork or Claude Code session started to produce a report or a pull request: Anthropic's computer use announcement gave these as instructions a user could hand to Claude. The channel for them was Dispatch, a single conversation shared across phone and desktop, which was later retired in Claude Cowork.